**Letting Claude use your own connections for a channel task**

Sometimes a task you give Claude in a Slack channel calls for a tool that you have connected on your own claude.ai account. Claude normally acts in channels through its own service accounts, but it can also use your connectors for the task you assigned. It does so only after you grant permission. In Claude Tag, this capability is called personal connectors in a channel.